Why would one model in a lineup need a special opt-in value? A developer asks this while building a crossword-construction helper on Claude Opus 4.5. The helper queries a word list and should rethink the grid after each lookup.

On Claude Platform, beta headers are how a developer reaches experimental features and new model capabilities before they become part of the standard API. The rethinking that the helper needs is interleaved thinking, meaning reasoning between tool calls, and on Claude Opus 4.5 and Claude Haiku 4.5 it has Beta status on the Messages API. The header value is:

```text
interleaved-thinking-2025-05-14
```

The header is only half of the setup. Claude Opus 4.5 and Claude Haiku 4.5 interleave only when the request also uses extended thinking, which is deprecated, so the crossword helper must send both.